Non-promptable is the mark carried by the user profile that the Claude Console creates or selects during Enterprise Frontier Safeguards (EFS) setup on Claude Platform. It applies when your application has no approved profile and you answer **No** to the Console's question about your end users with EFS selected. The mark is separate from approval. After copying the profile's ID, you wait for Anthropic to approve the profile.